Backend data retention for Claude Team and Enterprise plans

Anthropic's backend systems retain data sent through Claude Team and Enterprise plans. This retention exists in addition to the conversation history kept in the product, where prompts and conversations are maintained so users can see them. Users are able to delete chats from their visible history, and customers on the Enterprise plan can also set custom retention timelines for their organization's data.